On Monday, several designers at an agency report that local sessions in the Code tab of the Claude desktop app no longer start. The app had updated itself over the weekend, and the agency's administrator had earlier capped Claude Code versions.

That cap is `requiredMaximumVersion`, the managed setting that names the newest Claude Code version allowed to start (it requires Claude Code v2.1.163 or later). The desktop app carries its own copy of Claude Code. When the app updates, that copy can be newer than the ceiling, and local sessions in the Code tab then don't start.

To keep the copy from changing on macOS and Windows, the administrator turns off the desktop app's auto-updates. One exception remains: the Microsoft Store still updates an install that came from it.